**Computing what an eval variant costs**

One assumed price applied to every row is the wrong basis for costing a Claude API eval. Each row should be priced from its recorded tokens at the rates of its actual model, and cache rates count too, with the cache-read price differing by model. A second distortion arises when a language model grades the outputs: blending its bill into the total can shrink or conceal the gap between variants. Grading spend therefore goes in its own fields, `judge_model` and `judge_usage`.